A data engineer built two personal commands long ago, one named `ship` for promoting pipelines and one named `steward` for checking dataset ownership. Both names collide with Claude Code's built-in pull request commands: `/ship` opens a pull request, and `/steward` has Claude follow up on an open one. She wants neither built-in and prefers a single switch.

In Claude Code v2.1.331 or later, the `CLAUDE_CODE_DISABLE_SHIP` environment variable turns off both built-in commands. She sets it with this `env` entry in her user settings file:

```json
{
  "env": {
    "CLAUDE_CODE_DISABLE_SHIP": "1"
  }
}
```

She first removes any `skillOverrides` entry that turns off her own commands, such as `"ship": "off"`, and restarts Claude Code after the change.